The support lead at a bicycle retailer has been telling her team to keep chatter out of the Slack channel where Claude is present, fearing that every message Claude reads costs money. The rule is unnecessary. In Claude Tag, three things bill nothing and count toward no limit: reading a channel or group DM, deciding whether to reply, and giving short replies from what Claude already knows.

Charges begin when Claude starts a working session from the channel. That session is channel work, so it bills to the organization's usage balance and is capped by the monthly spend limit plus any per-channel limits. Her team can talk freely in the channel, and she can keep her attention on the working sessions, since those draw on the balance.